More than 300 million verified contacts, written as "300M+", is the size claimed for one B2B database offered as a Claude plugin. Its marketplace page also lists direct emails, phone numbers, mobile numbers and actionable buyer signals, and names prospecting, data enrichment and lead enrichment in sales, marketing and RevOps workflows as its uses. The database and sales intelligence platform behind these claims is Lusha.